An administrator granting access to Claude Platform on AWS, the Anthropic-run Claude service accessed from an AWS account, can pick a ready-made IAM policy when the access pattern is a common one. AWS supplies exactly five of these managed policies. Their names are `AnthropicInferenceAccess`, `AnthropicLimitedAccess`, `AnthropicReadOnlyAccess`, `AnthropicSelfHostedEnvironmentAccess`, and `AnthropicFullAccess`.